A retry rule borrowed from another project says: when a customer can't be charged, resend the call on the house. An engineer adds it to a service that supplies Claude API access to robotics clubs, along with plans for bulk jobs and hosted agents.

None of this works if Anthropic has limited the organization to billing customers, a restriction that it places on some organizations that pass Claude API access along. Under Linked billing (beta, part of Claude Platform OAuth), an app can normally pay for a request by setting `bill_to` to `self` or omitting `billing_policy`. A limited organization can't, and such model requests get `linked_billing_required`. Anything listed as unable to bill a customer is also off the table, including Message Batches and Claude Managed Agents. Questions about the limit go to Anthropic support, or to the organization's Anthropic account team if it has one.